**Q: An old script of mine calls `claude-3-opus-20240229` and gets an error every time. Outage?**

This is a retirement. Claude Opus 3 (`claude-3-opus-20240229`) was retired on January 5, 2026, and all requests to it return an error, so retrying will not help.

The upgrade recommended at retirement was Claude Opus 4.5, which launched on November 24, 2025. It offers significantly improved intelligence at a third of the cost of Claude Opus 3.

Researchers have a separate route. If your work depends on that specific model, you can request ongoing API access to Claude Opus 3 through the External Researcher Access Program.